When half of a plan-versus-account comparison is unknown, neither "Yes" nor "No" is permitted as the verdict, and the Match? cell states "can't compare — [the side that's missing]". The missing half gets its own marker in place of a blank or a guess: "— pending estate documents" if the plan gave no intended owner or beneficiary, and "— pending [system]" if no system reported the actual titling or beneficiary. These wordings govern the comparison table in the estate-and-tax-brief skill of Anthropic's Claude for Financial Advisors plugin.